**`thinking.type: "enabled"` and `output_config.format` with a zero-token budget**

`thinking.type: "enabled"` switches on extended thinking, and `output_config.format` requests structured outputs. Each needs generated output, so the Claude Messages API answers with an `invalid_request_error` when either one appears in a request that has `max_tokens: 0`, the setting used to pre-warm the prompt cache. Removing the thinking setting carries its own risk. The thinking configuration is rendered into the prompt, so a pre-warm whose configuration differs from that of the follow-up requests can write a cache entry that real traffic never hits.